URL mode elicitation is fundamentally different from MCP authorization, according to Model Context Protocol proposal SEP-1036 (created 2025-07-22). It plays no part in authorizing the MCP client's access to the MCP server, which MCP authorization handles directly. A server uses URL mode elicitation, which directs the user to a URL in the browser, when the server itself needs to obtain sensitive information or third-party authorization on behalf of the user. SEP-1036 has Final status, and protocol changes after finalization appear in the current specification.